**Q: `.mcpb` bundles look so easy that I figured I'd use one for our public SaaS integration too. Customers use Claude on their phones and in the browser. Any reason not to?**

Yes: that case calls for a remote connector. An MCP Bundle (MCPB) installs in Claude Desktop and runs on the user's machine, while a remote connector runs on your servers via HTTPS and is accessed through Anthropic's infrastructure.

Pick a remote connector over MCPB when you need any of these:

- Cloud services and public APIs with centralized infrastructure
- OAuth flows with server-side token management
- Distribution across Claude on web, mobile, and desktop
- Centralized updates pushed to all users
- Public-facing integrations used by multiple organizations

A public integration whose customers are on mobile and web matches at least the third and fifth items.